Three callers depend on an authorization server's URLs when OAuth runs through an MCP tunnel in Claude Enterprise. The MCP server needs to reach `jwks_uri` and any introspection endpoint, so their hostname must stay accessible to it. Members' browsers need an `authorization_endpoint` that they can load. For Claude, the token, registration, revocation and userinfo endpoints, along with `issuer`, move to the tunnel hostname of the authorization server's route. Dividing the document this way is part of publishing split metadata.